**The Kahoot! Plugin in the Claude Marketplace**

Kahoot! is listed as a plugin in the Claude marketplace under a three-word tagline, "Create kahoots instantly". A kahoot is the thing the plugin makes. According to the listing, the plugin transforms any topic, document or link into a live, interactive learning session in seconds.

The listing describes three ways to supply the starting material. A user can upload a PDF, paste in meeting notes, or describe an idea. From that input, the listing says, AI automatically generates a multiple-choice activity that is ready to play and tailored to the user's needs.

Three example users illustrate the intended audience, and each wants a different result:

- a teacher who is designing formative assessments,
- a manager who is running zero-prep icebreakers,
- a student who is creating personalized flashcards.

These examples cover both the classroom and the workplace, and the ten category tags on the listing span the same range. Education, Formative Assessment, Study Tools and Test Prep relate to teaching and study. Employee Training and Team Meeting relate to work. The remaining four, Quiz Maker, Interactive Quiz, Trivia and Engagement, are not tied to either setting. Formative Assessment repeats the wording of the teacher example, in which the kahoot serves as an assessment.

The statements about speed and automatic generation are the listing's own description of the Kahoot! plugin.